**Worked example: a first session in the Claude Code VS Code extension at 2.1.339**

Priya installs the Claude Code extension for VS Code on a new Windows laptop, at version 2.1.339 (December 7, 2026). The panel does not look like the one on her old machine. That release made new installs start in the panel's new look. She could go back by turning off `claudeCode.newLook` in the settings, but she keeps it on.

Halfway through typing a request, she presses the Up key. Her text stays, because the release changed Up in the new look to keep the draft instead of replacing it with an earlier prompt.

She then wants to change the effort level and types the command without a level:

```
/effort
```

The model picker opens, and she uses the Effort slider there. Version 2.1.339 introduced that behavior for `/effort` typed with no level.

Some messages later, she decides the conversation took a wrong turn and rewinds the session to an earlier point. In the new look, the release changed rewinding to continue in the same tab. The later messages are not lost: they are kept in an archived copy.

Finally she runs her tests in the terminal and uses the shortcut that focuses Claude. It works from there, since 2.1.339 extended the shortcut to the terminal. The change has a side effect on Windows, where programs running in the terminal no longer receive Alt+Y. A terminal program of hers that listens for that key combination will not see it.